`permission_policy` in Claude Managed Agents (beta) takes an object with a `type` field, for example `{"type": "always_ask"}`. You write it inside the agent's `tools` configuration when you create the agent. Nested under a toolset entry's `default_config`, it applies to the tools of that toolset. In Python, an entry for the agent toolset has this shape:

```python
{
    "type": "agent_toolset_20260401",
    "default_config": {
        "permission_policy": {"type": "always_ask"},
    },
}
```

The other policy types are `auto` and `always_allow`.